Homeowners often leave a renovation-estimate chat open overnight and pick it up at breakfast. The C# developer behind it is drafting a catch block that would resend the whole history whenever the server can't carry on from the last reply.

That block is unnecessary with the SDK thread helper for message threads, the beta Messages API feature (header `message-threads-2026-08-12`) that stores a conversation briefly so later requests carry only new messages. A thread is deleted no more than 1 hour after its last use, so an overnight gap ends it. When a continue request returns `thread_not_found`, `thread_already_continued`, or `thread_continue_in_flight`, the helper replays: it sends the full conversation once in a new create request.

The automatic replay covers those three codes. `thread_fingerprint_mismatch` and `thread_unsupported_request` errors still reach the application's code.